The Primary Owner of a company's Claude Enterprise organization gets a request from finance: they want to build spreadsheets inside Claude. He would like to start with that group only.

The feature is Claude Sheets, currently in beta. On Team and Enterprise plans, Owners and Primary Owners turn it on or off in Organization settings > Artifacts, under Templates. It is off by default on Enterprise plans and on by default on Team plans. Artifacts must also be on for the organization, so he checks that setting too.

Because this is an Enterprise plan, once Claude Sheets is on, custom roles can limit it to specific groups, such as finance. One more control exists on Team and Enterprise plans: an admin can turn off Sheets in Organization settings > Capabilities.